**Q: Surely the restricted Mythos models come with a bigger context window than Claude Fable, plus a premium price?**

Neither holds. Every Claude Fable and Claude Mythos model has a 1M-token context window and a 128K-token max output, and base prices line up version by version. Claude Mythos 5.2 and Claude Fable 5.2 both cost $8 input and $40 output per million tokens. Claude Mythos 5.1 and Mythos 5 cost $10 input and $50 output, the same as Claude Fable 5.1 and Fable 5.

Access is where they part ways. The Mythos models have limited availability: an organization must be verified through one of Anthropic's verification programs, such as the Cyber Verification Program, before it can use them.